The `/pre-meeting` skill in Anthropic's Claude for Financial Advisors plugin forbids Claude from computing risk figures in place of a portfolio analytics platform such as BlackRock Advisor Center. Without that platform, no volatility, stress, scenario or risk-driver figure that Claude worked out itself may appear, whether from assumed sensitivities, asset-class rules of thumb or the holdings, and no substitute table either. A figure that another connected system returns itself can be quoted, attributed to that system and paired with its reference. The analytics add to the portfolio data source's own performance and drift figures and never replace them.